**Memory stores on self-hosted Claude Managed Agents environments: attachment and limit**

Memory stores, which hold the lasting copy of an agent's memories, attach to a Claude Managed Agents session the same way in both kinds of environment. A session on a self-hosted environment names them in `resources` at creation time, exactly as a cloud session does. The C# and Go SDKs spell that field `Resources`. One session takes at most 8 stores. Memory stores in self-hosted sandboxes are in beta on the Claude API.